**I've got a contract sitting in my inbox and I honestly can't tell whether it's worth bothering a lawyer about. Would the LegalZoom connector for Claude help with that, or does it only book appointments?**

It does more than booking, according to its Claude marketplace listing. The listing says the LegalZoom connector performs real-time scans of legal documents to identify critical risks and important clauses. It also advises on when to engage an attorney, which is the question you are stuck on. If you do go ahead, it lets you share notes in advance. The listing describes these three steps, scanning, advising and note sharing, as happening "all within one workflow."